Kenji manages devices for a company with field staff spread across many sites. His first idea for applying the company's prompt policy was to push monitoring software to every laptop, and he dreaded chasing the machines that would miss the rollout.

Inference hooks, generally available on Claude Enterprise plans, makes that rollout unnecessary for checking Claude prompts. With the feature on, Claude sends every prompt to a server the company hosts, and the server answers allow or deny before Claude starts generating a response. Because this check happens inside Claude's infrastructure rather than on someone's device, it doesn't rely on anything installed on employees' devices. Kenji's work shifts to hosting the server that applies the policy and asking an Owner or Primary Owner to turn inference hooks on.